**Which flags does `ant` take for sending a message, and how is the message itself written on the command line?**

The subcommand is `ant messages create`, which sends a Messages API request to Claude from the terminal. A basic call uses three flags: `--model` for the model ID, `--max-tokens` for the token limit and `--message` for the message. Note the hyphen in `--max-tokens`, whereas the JSON body of a raw HTTP request spells the field `max_tokens`.

```bash
ant messages create \
  --model claude-opus-5-6 \
  --max-tokens 1024 \
  --message '{role: user, content: "Hello, Claude"}'
```

The value of `--message` holds a `role` and a `content`, wrapped in single quotes for the shell. This example addresses Claude Opus 5.6 through its ID, `claude-opus-5-6`, with a limit of 1024 tokens.